Joel Hron, CTO of Thomson Reuters, described the effect of Claude Cowork in a statement quoted in Anthropic's guide "Deploying Claude across your organization." His words were: "Claude Cowork helps teams do work at a scale that was hard to justify before. The human role becomes validation, refinement, and decision-making. Not repetitive rework." Thomson Reuters had piloted Cowork with Claude Enterprise.